**We corrected `resource` in our OAuth metadata an hour ago. Sign-ins through our Claude Enterprise MCP tunnel still ignore it. I expected a refresh after five minutes. What gives?**

The five-minute figure holds only when both metadata reads work. If you use a Tunnel OAuth configuration or split metadata, Claude stores two documents as a pair: the MCP server's OAuth metadata and the authorization server's.

- **Both reads succeed:** At a sign-in, Claude fetches both again once the saved copy is older than 5 minutes.
- **Either read fails:** Claude can go on using the saved copy for as long as 24 hours.

In the second case, a correction to either document is delayed, including your change to `resource`. The saved copy can't be cleared, so you have to wait until Claude reads the metadata again at a sign-in.